# Questions from developers using self-hosted sessions

These answers are for people who start Claude Code cloud sessions in a self-hosted environment, where sessions run on runners that their organization operates. Self-hosted environments are in public beta on Team and Enterprise plans.

**Why is the Linear connector missing from my session?**
Connectors, such as GitHub, Slack and Linear, are listed in a self-hosted session only after you have connected them in claude.ai Settings. Make the connection there first.

**I just connected it. What next?**
Start a fresh session. That is how a newly added connector gets picked up.

**My session failed as soon as a runner picked it up. Where is the reason?**
Open the session in claude.ai/code, where the error is displayed. When the error says git couldn't authenticate, the runner's git credentials need checking, so pass the message to whoever operates the runners.

**Could one of my commands have run twice?**
It could, if the runner was lost while the command was executing. When the session resumes on a different runner, the interrupted tool call appears to Claude with a result saying its outcome is unknown, and the command can run again.

**What should I do about that?**
Look at the last command before the interruption. If repeating it would have a visible effect, check the system it touched to see what happened.